**Watching my agent's log, I see Claude write a throwaway Python file, run it, then produce the real change. Wasted effort?**

No. Claude's latest models sometimes create new files for testing and iteration, especially Python scripts, and use them as a temporary scratchpad before saving the final output. Using temporary files this way can improve outcomes, particularly in agentic coding, where Claude works on code through tools.

The cost is that new files can be left behind. If you'd rather have fewer of them, Anthropic's guidance for current models (including Claude 4.6 and later and Claude Haiku 4.5) suggests asking for cleanup:

```text
If you create any temporary new files, scripts, or helper files for iteration, clean up
these files by removing them at the end of the task.
```

That wording still allows the scratchpad during the work and has Claude remove it when the task ends.